Anthropic's Enterprise AI Transformation Guide for Life Sciences argues that the sector demands a measured approach to AI adoption. It contrasts life sciences with industries where "move fast and break things" is acceptable. The guide's recommendation is to begin with lower-risk, high-value applications, on the reasoning that these build capability and trust before an organization tackles more complex scientific decision support.